**Running Claude Code without leaving WSL1**

Converting to WSL2 is the cleanest cure for Claude Code's `Exec format error`, but some setups have to stay on WSL1. There, the workaround is to start the binary by way of the dynamic linker, `/lib64/ld-linux-x86-64.so.2`. Inside WSL, put the definition below in `~/.bashrc`, changing the path when the home directory is somewhere else. Load it with `source ~/.bashrc`, then retry the `claude` command, which now calls this `claude()` function:

```bash
claude() {
  /lib64/ld-linux-x86-64.so.2 "$(readlink -f "$HOME/.local/bin/claude")" "$@"
}
```